**Worked example: classifying five idle events from a Claude Managed Agents session**

A research agent built on Claude Managed Agents uses async tools, and its log holds five `session.status_idle` events. The task is to label each one as refused or not refused. One rule decides the label: a turn counts as refused if `refusal` appears in `stop_reason.type`, in `stop_details.type`, or in both.

| Event | `stop_reason.type` | `stop_details` | Label |
| --- | --- | --- | --- |
| 1 | Another value | `null` | Not refused |
| 2 | `refusal` | `type` is `refusal` | Refused |
| 3 | `refusal` | `type` is `refusal` | Refused, possibly a repeat |
| 4 | Another value | `type` is `refusal` | Refused |
| 5 | `refusal` | `null` | Refused |

Event 1 is the ordinary case. Neither field signals a refusal, and `stop_details` is `null`, as it is for all turns that end without one.

Event 2 carries both signs. Event 3 looks the same, and here the async tools matter. In a session that uses them, an idle event that comes later can report a refusal that was already reported. The label for event 3 is correct, but the event doesn't prove that a second refusal happened.

Event 4 would be missed by code that reads only `stop_reason.type`. Event 5 would be missed by code that reads only `stop_details`. Event 5 also shows that the `null` rule runs one way: a turn that wasn't refused always has `null` there, yet `null` alone doesn't clear a turn, because `stop_reason.type` may be the sole signal.